**My request to create a Claude Tag bundle timed out. Bundle names must be unique, so an immediate retry would just be rejected if the first one worked, right?**

No, names don't protect you. In the Claude Tag API (beta, Claude Enterprise plan), two bundles can have the same name, so a repeated `POST /v1/organizations/claude_tag/bundles` can leave you with a duplicate if the first request went through. When a create request times out or returns a `5xx` error, wait a minute, then list your bundles and check whether the new one is there. Send the request again only after that check. Build the same wait and lookup into any automatic retry logic for this call.